A finished workflow run in Claude Managed Agents (beta) normally hands a turn back to the agent that the session runs. The run was the background execution of a program that agent wrote to run many agents. In that turn the agent reads what the run did, and it can then answer you or start another run. The turn is not guaranteed: in some cases it comes later, and in some it does not come.